A team lead in fund operations finds that the group mailbox fills faster than her staff can read it. Simple internal questions pile up next to requests that are about to come due, and she fears missing one.

Anthropic's guide "The AI Investment Firm" describes handing shared-inbox triage to an agent. The operations team has the agent watch its shared mailboxes, and the agent handles incoming mail in three ways. It sorts and routes incoming requests. It answers routine internal requests from systems of record, the systems that hold the firm's own data. It escalates anything close to its deadline to the team.

The agent's answering role, as the guide states it, covers routine internal requests. The guide counts inbox triage as routine work that agents handle while the team works through the reconciliation mismatches, or breaks, that need judgment.